The operations director at a large regional food bank is weighing a move to software built by a peer organization. Her main worry is how long it will take to get set up and to teach staff the system. If the software is FreshTrak, Anthropic's case study on its maker, Mid-Ohio Food Collective, has a relevant figure. With Claude, the Food Collective cut onboarding and training time for partner food banks by 50%. At the time of the case study, it was bringing on five more of the country's largest food banks. Expansion had been hard before, because every food bank is its own organization and every state has its own regulations for federal food programs, so each deployment had meant adapting the software by hand.